**Q: Required elements for each chart in the initiating-coverage report template?**

Three, and they apply to tables as well as charts. The Equity Research Initiation Report Template, part of the initiating-coverage skill in Anthropic's anthropics/financial-services repository, says every chart or table must have sequential numbering, a descriptive title and a source line. Sequential numbering means Figure 1, Figure 2, Figure 3 and onward, continuing through the entire report instead of starting over partway. The source line, which credits where the data came from, always sits at the bottom. The template shows the three elements together in this layout:

```
Figure X - [Descriptive Title]
[Chart/Table/Graph content]
Source: Company data, [Firm Name] estimates.
```